Complete looks in place of individual products: that was how a Nov 12, 2026 article among Anthropic's Claude enterprise announcements characterized a more personalized way of shopping online. The tool offering this approach uses Claude, and the article called it new at the time. It is J.Crew's Style Advisor.